**Claude Code plugins** are extensions that enhance Claude Code, Anthropic's agentic coding tool. The plugins README in the `anthropics/claude-code` repository names four things that they add: custom slash commands, specialized agents, hooks (event handlers) and MCP servers. Plugins can be shared across projects and teams, which provides consistent tooling and workflows.